Spend limit increase requests in Claude Enterprise give members a way to keep working after they hit a spend limit. A member is notified as they near their limit, and once they reach it they can request more. The request goes to the organization's admin, meaning someone with the Owner or Primary Owner role, which can change spend controls. This applies to Enterprise organizations on usage-based billing.